A community radio station's playlist agent has a red "stop" button that a volunteer wired up in an afternoon. Pressing it retires the host's stored logins, on the theory that the agent halts once they are gone. In testing, the run in progress stayed alive, and the host's next show prep would not work.

Both results are expected on Claude Managed Agents (beta). The button calls `POST /v1/vaults/{id}/archive` on the host's vault, the collection of credentials that a session references through `vault_ids`. Archiving a vault does not end running sessions; they continue. Any future session that references the archived vault fails.

Credentials are re-resolved periodically during a session, so the archival does take effect on the running session's credentials without a restart. The volunteer relabels the button "remove my connected accounts" and stops passing that vault's ID when creating sessions.